Two weeks before opening registration, the organizer of an amateur astronomy forum asks whether members could enter with their Claude accounts, and whether that could be the only door on launch day. Signing in with Claude, set up through an OAuth app in the Claude Console, covers the first request. The second needs more care, because the feature is a Beta Service. That means prerelease software, provided under the forum's agreement with Anthropic, such as the Commercial Terms of Service, and under the Service Specific Terms. Endpoints, parameters, and behavior can change while the beta runs, so sign-in code that works today may need edits later. Anthropic also warns that the feature might not be suitable for production use. The organizer should weigh both warnings before making it the forum's sole way to log in.